A library makerspace volunteer, Ilse, has a finished cable organizer in Claude and a printer warming up beside her. She isn't sure how the model gets from the screen to the machine.

Claude 3D Builds, in beta on Pro, Max, and Ultra plans, handles this from its Build it view:

1. Open Build it. When the print bed isn't visible, click "Parts," then "View bed."
2. Choose the printer.
3. Click "Download 3MF."
4. Open that file in the printer's slicer, the software that prepares a model for printing.
5. Check the settings, and switch on supports if the design needs them.

The 3MF format is meant for 3D printing with colors and print settings, but Ilse still reviews those settings in the slicer before starting the job.